A video platform cleans up auto-generated subtitles for every upload. The queue never empties, creators wait on the result, and some transcripts run for many hours, so the current code chops them into small pieces.

Claude Haiku 5.5 (`claude-haiku-5-5`) suits this mix of volume, speed, and length. Anthropic launched it on October 7, 2026 as its most capable model tuned for high-volume and latency-sensitive work. It has a 1M token context window, the space for text the model works with in a request, and 128k max output tokens.

Two cautions apply if the pipeline was built on Claude Haiku 4.5. Code written for that model can break on Claude Haiku 5.5, so the swap needs testing. The Claude Haiku 5.5 tokenizer also produces more tokens for the same text, so old token counts per transcript need remeasuring.